**The "Claude Tag has been turned off" reply in Slack**

"Claude Tag has been turned off for your Claude organization (the one this Slack workspace is connected to). A Claude admin for that organization can turn it back on in Claude admin settings." is a reply Claude can give when someone mentions it in Slack. Claude Tag is the product that lets people mention `@Claude` in a Slack workspace paired with a Claude organization. The reply has two possible causes: the **Enable Claude Tag in Slack** switch is off in admin settings, or the organization isn't enabled for Claude Tag.